On his first day, a new hire signs in to Claude and ends up on his settings page. There is no chat, no Cowork and no Claude Code to open, and he assumes his account failed to set up.

The account is working as configured. On Claude Enterprise plans, a member whose role is "Custom" gets access entirely from the custom roles assigned to their groups. When those roles don't grant any product access, the member lands on their settings page at sign-in with no products available to use.

To fix it, an Owner, a Primary Owner, or someone in a custom role with Identity & Access set to "Can manage" goes to Organization settings > Roles and makes sure a role assigned to one of his groups grants the capabilities he needs. Each feature must also be enabled at the organization level.